**Checking whether your deployment can use Resumable Messages**

Before planning around Resumable Messages, the Claude API feature that lets a paused turn continue in a later request, check three things: the terms, the platform and the model.

*Terms.* The feature is in beta, under the header `resumption-2026-10-08`. It is provided under your agreement with Anthropic (the Commercial Terms of Service, for example) and the Beta Services section of the Service Specific Terms.

*Platform.* Every platform below offers it as a beta.

| Platform | Restriction |
|---|---|
| Claude API | None noted |
| Amazon Bedrock | Not in AWS GovCloud |
| Amazon Bedrock (bedrock-runtime) | InvokeModel only, not Converse; not in AWS GovCloud |
| Claude Platform on AWS | None noted |
| Claude Models on Google Cloud (Anthropic managed) | None noted |
| Claude Models on Google Cloud (Google managed) | None noted |
| Microsoft Foundry | None noted |

A team that calls bedrock-runtime through Converse has to move those calls to InvokeModel to resume turns. A team in AWS GovCloud cannot use the feature on either Bedrock option.

*Model.* The supported models, grouped by family, are these:

- Fable: `claude-fable-5-2`, `claude-fable-5-1`, `claude-fable-5`
- Mythos: `claude-mythos-5-2`, `claude-mythos-5-1`, `claude-mythos-5`
- Opus: `claude-opus-5-6`, `claude-opus-5-5`, `claude-opus-5`, `claude-opus-4-8`
- Sonnet: `claude-sonnet-5-6`, `claude-sonnet-5-5`, `claude-sonnet-5`
- Haiku: `claude-haiku-5-5`

The list has fourteen models. `claude-opus-4-8` is the only version 4 model on it, and `claude-haiku-5-5` is the only Haiku model.